**Switching models fails after a hand edit**

Fatima maintains internal tools at a logistics company. She edited her Claude Code settings by hand, and later she tried to choose a different model in VS Code. The change failed with an error, and she wonders whether the model is unavailable to her.

The Claude Code VS Code extension words this error in either of two ways:

```
Couldn’t set the model: Settings file is not valid JSON
Failed to set model: Settings file is not valid JSON
```

Both messages name the same problem, a settings file whose contents aren't valid JSON, and both have the same fix: repair the broken settings file. Fatima should correct the file so that it is valid JSON and then set the model again.